**Q: I found SEP-1024 while building an MCP client. Can I treat it as the current rulebook for local server installs?**

Not as the final word. SEP-1024, titled "MCP Client Security Requirements for Local Server Installation," is a Standards Track proposal for the Model Context Protocol (MCP), written by Den Delimarsky and created on 2025-07-22. Its status is Final, and it is kept as a historical record of the design as it was accepted. Anything that changed in the protocol after finalization does not appear in it. Read SEP-1024 for the accepted design and its reasoning, then check the current MCP specification and its changelog, which are authoritative for what your client is required to do.